# How to find out which permissions an RBAC Role grants with the Claude API

A developer who wants to know what a particular role grants can ask the Claude API through its List RBAC Role Permissions endpoint. An RBAC Role is a role in the sense of role-based access control (RBAC), meaning that it grants a set of permissions. The endpoint belongs to the beta organization section of the API reference.

1. Choose the role. The request names one role by its ID, which fills the path parameter `rbac_role_id`.

2. Build the path. The template is shown below, and the role's ID replaces `{rbac_role_id}`, braces included.

   ```
   /v1/organizations/rbac_roles/{rbac_role_id}/permissions
   ```

3. Send the request with the `GET` method. The operation lists the permissions granted by the role named in the path.

4. Repeat for other roles when comparing them. Because the path holds a single `rbac_role_id`, looking at the permissions of two roles through this endpoint means two `GET` requests, each with its own ID.

Two spellings are easy to confuse. The documentation address, `https://platform.claude.com/docs/en/api/beta/organization/rbac_roles/permissions`, uses the singular `organization`, whereas the request path uses the plural `organizations`. The same documentation page, titled "Permissions", also presents the `BetaRBACRolePermission` object.